On her first day as a contractor, Mei receives a new laptop and access to a client's Databricks environment. Her command-line tools are not yet signed in to anything, and she is not sure the right one is even installed.

The `/setup` command in the Databricks plugin for Claude sets up Databricks CLI authentication:

```
/setup
```

It proceeds in three steps. First comes an install check. Next is the profile, which can use OAuth, a PAT or a service principal, and which can be workspace-level or account-level. The last step is verification.

For Mei, the install check settles her doubt about the CLI. The profile step is where the authentication type and the level are decided, and the final step verifies the setup.